**Which apps support MCP resources and prompts**

*Q: MCP is a standard, so I assume anything that connects to my server gets the tools, resources, and prompts alike. Correct?*

Not every app supports resources (data such as documents) and prompts (saved messages), so check first which apps will connect to your MCP server. Claude Code and the Claude app support tools, resources, and prompts. An app you build with the Claude API is more limited if it connects through the MCP connector, a beta feature that handles the connection for you: it can currently use only tools. A server whose documents attach fine in the Claude app won't be able to deliver them as resources to an app using that connector.